A hobbyist who ships a small video-trimming tool receives an email from one of the copyright holders of the code inside it, saying his distribution breaks the license. He has never had such a message from that holder before and wants to know whether he has lost his rights for good.

If the code is FFmpeg 7.0.2, the terms are the GNU General Public License v3.0, reproduced for it in THIRD_PARTY_NOTICES.md in the anthropics/skills repository. Section 8 reinstates his license from that particular copyright holder permanently when three conditions all hold. The holder notified him of the violation by some reasonable means. This is the first notice of violation of the License, for any work, that he has received from that holder. He cures the violation prior to 30 days after receiving the notice. The reinstatement concerns only the license from that holder.